**Q: Here's an odd one from my logs: a response has a `fallback_message` entry in `usage.iterations`, and continuing the message thread from its `id` gives `thread_not_found`. The thread was seconds old. What happened?**

The API never stored that response. A message thread (Messages API beta, header `message-threads-2026-08-12` on every request) keeps one model, and a `fallback_message` entry means a server-side fallback model wrote the turn.

Check `usage.iterations` after each response. When the entry appears, send the full conversation from your own copy, including that response and your next message, in a new request with `"thread": {"type": "create"}`. Keep the server-side fallback beta header on that request. The SDK's thread helper does this for you, so only hand-written loops need the check.